An operations manager for a chain of bike repair shops gets a weekly question from the owner: are customer messages being answered on time, and how are the numbers trending? He would like to look up past exchanges and check performance without leaving Claude.

The Unthread plugin in the Claude marketplace is aimed at this. According to its listing, users can "Search conversations, monitor SLAs, and analyze support metrics directly from Claude." An SLA, or service level agreement, is a commitment about support service, such as how quickly customers get a reply. So the three jobs he cares about, finding conversations, watching SLAs and studying metrics, are the three the listing names. He would add Unthread through the "Add to Claude" link at claude.com/marketplace/plugins/unthread.